**What happens to background watches when a subagent is stopped**

Stopping a subagent in Claude Code, for example from `/tasks`, also ends any background watches that the subagent started. To end a watch in other ways, tell Claude to cancel it, or end the session altogether. The watches in question are monitors, created with the Monitor tool, which lets Claude follow things like a log file or CI job without pausing the conversation.